`strictKnownMarketplaces` is Claude Code's allowlist for plugin marketplaces. Its value is an array of marketplace source objects, and it restricts which sources users in an organization can add and install plugins from. The key is managed-only, so it lives in the settings the organization deploys. Enforcement isn't limited to the moment a marketplace is added: Claude Code also applies the allowlist on plugin install, update, refresh, and auto-update.